# Reference: `IMeetingAICompanionQueryItem`, the AI Query answer object

In the Zoom Meeting SDK for Windows, each answer from AI Query (AI Companion's feature for questions about meeting content) reaches the app as an `IMeetingAICompanionQueryItem*`, the argument of the callback `onReceiveQueryAnswer`. The methods below are those used in the AI Companion example of the partner-built Zoom plugin, in the repository anthropics/knowledge-work-plugins.

| Method | Role |
|---|---|
| `GetQueryID()` | Returns the query's ID |
| `GetQustionContent()` | Returns the question; this spelling is the one in the example |
| `GetAnswerContent()` | Returns the answer |
| `GetTimeStamp()` | Returns the timestamp as a `time_t` |
| `GetErrorCode()` | Returns a `MeetingAICompanionQueryRequestError` |
| `GetErrorMsg()` | Returns the error message |
| `Feedback()` | Sends the user's view of the answer's quality |

The error code decides which branch runs. `MeetingAICompanionQueryRequestError_OK` is the one value for which the example displays the answer, and any other value sends it to `GetErrorMsg()`.

```cpp
void onReceiveQueryAnswer(IMeetingAICompanionQueryItem* pQueryItem) override {
    if (pQueryItem) {
        const zchar_t* queryId = pQueryItem->GetQueryID();
        const zchar_t* question = pQueryItem->GetQustionContent();
        const zchar_t* answer = pQueryItem->GetAnswerContent();
        time_t timestamp = pQueryItem->GetTimeStamp();

        MeetingAICompanionQueryRequestError errorCode = pQueryItem->GetErrorCode();
        if (errorCode == MeetingAICompanionQueryRequestError_OK) {
            // Display answer to user
        } else {
            const zchar_t* errorMsg = pQueryItem->GetErrorMsg();
        }
    }
}
```

Feedback appears in the success branch of the example, as commented-out calls meant for when the user indicates the answer's quality. `Feedback()` is shown with two arguments, `MeetingAICompanionQueryFeedbackType_Good` for a good answer and `MeetingAICompanionQueryFeedbackType_Bad` for a bad one.